**Where mid-loop text goes in a Claude API tool loop**

A tool loop on the Claude API alternates between Claude's `tool_use` blocks and user messages that return `tool_result` blocks. Text often arrives in the middle of such a loop, and its correct position depends on who wrote it. On models with preserved thinking, editing a message that was already sent can invalidate the thinking that follows it, so the position has to be right on the first send.

Words that the end user typed while Claude was busy belong in the user message that returns the tool results. The application places them in a text block behind the final `tool_result`, and it does this before that message goes to the API for the first time.

An updated value that originates with the operator, meaning the developer who runs the application, has a second option: a message with `role: "system"`. That option does not suit the user's words. When a system message that follows tool results carries what the user said, Claude Sonnet 5.5 and Claude Haiku 5.5 can take it for a prompt injection and ignore it. Claude Sonnet 5.5 can react the same way to the operator's own instructions and reminders when one follows every tool result.

Two kinds of turn leave no room for added text beside the results. One is a turn in which Claude also called a server tool whose result has not come back yet. The other is a turn that used programmatic tool calling. After either one, the user message carrying the results may contain `tool_result` blocks and nothing else, and the extra text waits for the following user message.